# Troubleshooting: The Claude Code Background-Session Supervisor Does Not Respond

**Background.** Claude Code's background sessions are hosted by a supervisor, which the `claude daemon` commands inspect and control.

**Is it running?** Start with the status command:

```bash
claude daemon status
```

The output lists the supervisor's state, its version, its socket directory, and its worker count. An exit code of 1 means that the supervisor isn't running.

**What is it logging?** The supervisor's log file is `~/.claude/daemon.log`. The following command follows that file and prints new lines as they arrive, until you press `Ctrl+C`:

```bash
claude daemon logs
```

**Recovery.** The remedy for an unresponsive supervisor is `claude daemon stop --any`. Be aware that this stops the hosted sessions along with the supervisor. To spare them, add `--keep-workers`, which leaves background sessions running so that the next supervisor can reconnect to them. The `--any` flag confirms that you want to stop an on-demand supervisor, and on-demand is the default.

```bash
claude daemon stop --any --keep-workers
```

**Watching it directly.** `claude daemon run` runs the supervisor in the foreground of the current terminal and prints its log there.

**Ruling out setup problems.** For the installation and settings, run `claude doctor`. It needs no session and prints read-only diagnostics that include install health, settings-file validation errors, and Remote Control eligibility. Because it only reports, use the in-session `/doctor` checkup when you want fixes applied.